**One status line configuration for Windows, macOS and Linux**

When a single configuration for Claude Desktop on third-party (3P) reaches several operating systems, as a bootstrap server's response can, per-system status line paths go under `win32`, `darwin`, or `linux` inside `platformOverrides`. Systems left unlisted fall back to the mandatory top-level `command`:

```json
{
  "sessionStatusLine": {
    "command": "/opt/example/bin/status-line",
    "platformOverrides": {
      "win32": { "command": "C:\\Program Files\\Example\\status-line.ps1" }
    }
  }
}
```

Here Windows runs the `.ps1` script, and macOS and Linux run the `/opt` program. Wait until all devices reach 4.16336.0, because older versions reject the entire `sessionStatusLine` key and display nothing. A macOS profile, Windows registry policy, or Linux configuration file takes `command` alone.